**Q: Some of my teammates aren't listed in the Team table on the Desktop usage page. Who gets a row, and what does it show?**

The **Team** table on the **Desktop usage** page, part of usage analytics for Claude Desktop third-party (Desktop 3P) deployments, depends on the period that you choose at the top of the page. A member gets a row if, during that period, they reported usage or downloaded your organization's settings in Claude Code. Someone who did neither in the period isn't listed, so check which period is selected.

Each row shows the member's name, email, sessions, tokens, last active day, and last settings download.